The unbroken-run rule of preserved thinking on the Claude API defines which replayed `thinking` blocks a client may omit. Whatever is kept has to be a contiguous stretch of the original sequence. Three forms satisfy it: removing blocks from the start of the history, oldest first; removing them from the end; and removing all of them. Anthropic documents the three under "Leave out thinking". The omitted reasoning is lost to the model, but the blocks that stay are still valid. A gap in the middle violates the rule.